**Error 105035 in the Zoom Windows Meeting SDK**

Error code `105035` is a file signing error that appears when running the Zoom Windows Meeting SDK. Its root cause, according to the troubleshooting guide in the partner-built Zoom plugin (anthropics/knowledge-work-plugins, SDK v6.7.2.26830), is re-signing protected SDK files or adding new signatures to them. The fix is to skip signing those files during the build and deployment process. If the error persists even though the files were not re-signed, the guide directs developers to the Zoom Developer Forum at devforum.zoom.us.